### Claude Code v2.1.273 and the gateway 403 message

Claude Code v2.1.273 marks the change in how a 403 on a Claude apps gateway session is reported. Before that version, the 403 showed a generic message, either `Please run /login` or `Failed to authenticate`, and signing in again didn't clear the refusal. Starting with v2.1.273, the error reads `Gateway refused the request` and directs you to your gateway administrator, because the gateway or the upstream behind it refused the request.